**Briefing: the Diffchecker plugin in the Claude marketplace**

Diffchecker is a plugin listed in the Claude plugin marketplace, at claude.com/marketplace/plugins/diffchecker. The plugin and its maker share a name: the listing says "Made by Diffchecker." The listing also carries the label "Anthropic verified." These two labels give different information, since the first names the developer and the second shows Anthropic's verification.

The listing sums up the plugin in one sentence: "Compare text, images, and spreadsheets, or redline Word and PDF documents, on your computer with Diffchecker Desktop."

That sentence names two kinds of work. The first is comparison, which means finding where two items differ, and the listing applies it to three kinds of content: text, images and spreadsheets. The second is redlining, the practice of marking up a document so that the changes from one version to another are visible. For redlining, the listing names two document formats, Word and PDF. Together, the two kinds of work cover five types of input.

The end of the sentence says where the work happens and with what. According to the listing, both comparison and redlining take place on the user's own computer, and the tool used for them is Diffchecker Desktop.